**Events and geometry in the Zoom Layers API**

An app that uses the Layers API of the Zoom Apps SDK needs to know when it may draw, when to redraw, and where its elements land. The Layers API reference in the Zoom plugin's `zoom-apps-sdk` skill answers the first two questions with events.

`onRenderedAppOpened` marks the start. It fires when the rendering context is ready, after which `drawParticipant`, `drawImage` and `drawWebView` can be called safely. In Camera Mode, which overlays the user's own camera feed, it is also the best signal that CEF (Chromium Embedded Framework) has initialized.

`onMyMediaChange` reports later changes to the user's video: a camera switch, the "Original ratio" toggle or the "HD" toggle. The event carries the source video's size in device pixels, so the app can redraw its layout if needed.

```javascript
zoomSdk.addEventListener('onMyMediaChange', (event) => {
  // event.media.video.width / height — device pixels of source video
  // Redraw your layout if needed
});
```

Those values describe the source video. The space that Camera Mode draws into is described by `renderTarget`: coordinates are raw pixels relative to its dimensions, 1280×720 by default and configurable. An app reads them as `config.media.renderTarget.width` and `config.media.renderTarget.height`, where `config` is the object that `zoomSdk.config()` returns.

Depth is set by `zIndex`. All three element types (participant, image, webview) share the same z-index space, so they can overlap, and the higher value renders on top. The reference arranges them in three tiers, with background images at the bottom (0), participant videos in the middle (1), and WebViews and interactive overlays above them (2 or higher).